The variables `CMA_STORE__CREDENTIALS_ENCRYPTION_KEY` and `CMA_STORE__CREDENTIALS_ENCRYPTION_KEYS_RETIRING` hold the encryption keys of a self-hosted Claude Managed Agents server with `store.backend: postgres`. The first is the current key, 32 random bytes in base64, which encrypts the credentials stored in the database. The Docker Compose and Kubernetes installs set it. The second holds earlier keys that the server can still decrypt with during a key rotation, and it needs the current key to be set. Both settings are environment only, meaning that the server refuses to start if either appears in its settings file.